Settle events are the only events a Claude Managed Agents session accepts while it sits at its budget cap (`stop_reason: budget_reached`). There are four of them:

- `user.tool_confirmation`
- `user.tool_result`
- `user.custom_tool_result`
- `user.interrupt`

Any event that would start new work is refused, and `user.message` falls in that group. The refusal is a 400 error that names the list of accepted events.